**Someone on my team pasted "SES-12" in chat and asked me to pull up that exploratory session in TestDino. I'm assuming I can hand that straight to Claude without hunting for some internal identifier. Right?**

Yes, that works. In TestDino's session tools, the `sessionId` parameter accepts either an internal ID or a counter-style ID such as `SES-12`. The testdino-sessions skill in the TestDino plugin documents both forms, so the short ID your teammate sent is enough to identify the session. Asking Claude to show `SES-12` fits the `get_session` tool, which the skill uses to inspect one exploratory testing session in detail. If you do have the internal ID, `sessionId` takes that as well.